A franchise operator's developer holds a key meant to read all of the company's linked Claude organizations. She is building a regional report of add-ons and needs to tell each request which region's organization to look at.

The Plugins API for Claude Enterprise organizations accepts an `organization_id` query parameter on any `GET` endpoint. Its value is the organization UUID shown in claude.ai's settings, and the `org_`-prefixed form of the ID is accepted as well. With a `read:org_audit` or `read:compliance_org_data` key created for all linked organizations, she sends:

```
GET /v1/organizations/plugins?organization_id={organization_id}
```

Without the SDK or CLI, the request also carries the `x-api-key` and `anthropic-version: 2026-10-21` headers.

The parameter is for reading only, since writes do not accept `organization_id`. If her shared request helper appends it automatically, it must leave it off calls that upload, change or delete plugins.